**Q: My skills-directory plugin won't load in Claude Code on my work laptop, and the error mentions "strictPluginOnlyCustomization". I never set anything like that. Where is it coming from?**

It comes from your organization. `strictPluginOnlyCustomization` is a managed setting, meaning it is part of your organization's managed settings for Claude Code, and it can block skills-directory plugins. When it does, Claude Code shows a message containing this text:

```text
won't load as a plugin because your organization's managed settings set "strictPluginOnlyCustomization"
```

The stated reason for the block is the managed setting, which explains why you see it without having configured it yourself.